The shortest Python script that says "Hello" to `claude-opus-5-6` through Claude Platform on AWS holds no region or workspace ID in its code. Those two required values come from the environment (`AWS_REGION` and `ANTHROPIC_AWS_WORKSPACE_ID`), and there is no fallback for either. The class that reads them when given no arguments is `AnthropicAWS`.

```python
from anthropic import AnthropicAWS

client = AnthropicAWS()  # region and workspace ID from env
client.messages.create(model="claude-opus-5-6", max_tokens=1024,
                       messages=[{"role": "user", "content": "Hello"}])
```